**I change some Swift, build, launch, click around, repeat. Can Claude Code do that checking loop for me, or does it stop at compiling?**

It can compile and verify a macOS or iOS app in one pass using computer use, the Claude Code CLI feature that lets Claude operate apps on macOS 14 or later in an interactive session. Enable `computer-use` in `/mcp`, then describe both the build and the check:

```text
Build the MenuBarStats target, launch it, open the preferences window,
and verify the interval slider updates the label. Screenshot the
preferences window when you're done.
```

Given that prompt, Claude runs `xcodebuild`, starts the app, works through the UI, and reports its findings. You approve the app for the session the first time Claude needs it.